"If a few addresses are wrong, they just bounce, so where's the harm?" asks Owen, who owns a small roofing firm and is about to email a list of property companies from his business account.

The outreach-composer skill in Anthropic's Small Business plugin answers him in the warning of its sample batch output. Inferred contacts are those whose addresses have not been verified, and the sample flags them by name:

```
⚠ 3 of 12 contacts are inferred, not verified: Corwin & Bay, Delta Park, Sunfield.
  Recommend confirming those addresses first — bounces at volume hurt your
  sending domain for months, including your customer mail.
```

According to that warning, the damage from bounces at volume lasts for months and reaches beyond prospecting to the mail Owen sends his customers. The recommended step is to confirm the inferred addresses before sending.